Tracking technical debt scores and modernization readiness in living inventories is one sign of a more mature practice. Other signs are dedicated teams that work to standardized processes and clear metrics, and AI tools that analyze legacy code on a continuous basis to document business rules and propose refactoring. Together these describe the Systematic level, third of four in the example maturity model of Anthropic's code modernization playbook.